To see what each skill costs and how often it gets used, Anthropic's single agent loop kit turns to the Claude Code command `/skill-doctor`. To draft skills and audit them, it turns to `/skill-creator`, which comes from running `/plugin install skill-creator@claude-plugins-official`. Skills matter in this kit because its fold step replaces a subagent with a skill and tools inside the main agent, and the kit hands these jobs to existing commands instead of building its own versions.